**Q: After a subagent reports back in Claude Managed Agents, is it gone? I'd like my lead to ask the reviewer a second question without re-explaining everything.**

It's still there. A subagent works in its own session thread, an event stream with a separate conversation history, and in Managed Agents (beta) that thread is persistent. It stays available until you archive it. Your lead can send a follow-up to the reviewer it called earlier, and the reviewer retains everything from its prior turns.

Threads of a dynamic workflow run behave differently. The agent can't send follow-up messages to those, and the server archives each of them by the end of the run. For back-and-forth with a specialist, delegate to a subagent.